Sending a plain string to Claude doesn't mean that a plain string comes back. A Messages API request with `"Hello, Claude"` as its user text can produce `[{"type": "text", "text": "Hello!"}]`, an array holding one `text` block. The field in both cases is `content`. Requests accept a string or an array of blocks there, so the array from a response can be placed back into `messages` as an `assistant` turn without conversion.